A developer of a fitness-coaching app draws a diagram of where trace data travels. He wants to delete old traces and assumes there is a retention setting somewhere in the Claude Console for them.

Two paths matter for OpenTelemetry on Claude Platform. Spans produced by the Claude SDK go directly from the app's environment to its exporter, the component that ships spans onward. Spans produced by the Claude API are sent by Anthropic to a *destination*, the OTLP/HTTP endpoint that the organization specifies.

After delivery, the span data is held by the service he chose, outside Anthropic. That service's retention and access controls govern it. To decide how long delivered traces are kept or who can read them, he uses the controls of the observability service that stores the data.